Mei, the engineer on call at a nonprofit, is switching her team's Slack assistant to the newer copy of its sample code. She wonders whether anything outside the code still points at the old setup.

One setting does. The Slack × Claude Managed Agents app, built on Anthropic's hosted runtime for stateful, tool-using agents, has an Anthropic webhook route, the path on the app where Anthropic's webhook calls arrive. That route changed when the app moved from `anthropics/claude-cookbooks` to `anthropics/claude-quickstarts`:

```
old: /cma-webhook
new: /managed-agents/webhook
```

Anyone who set up the old version has to update the endpoint URL in Claude Console → Manage → Webhooks, because the URL registered there still uses the old route. Mei opens that page and edits her endpoint URL so that it uses `/managed-agents/webhook`.